After a budget review, Amara cannot find the notes Claude took and asks her administrator, Ben, where they went. Ben has been searching projects by title without luck.

The Compliance API activity feed (`GET /v1/compliance/activities`) names the destination. The Claude Meetings assistant's `meeting_assistant_started`, `meeting_assistant_stopped` and `meeting_assistant_updated` activities each have an optional `claude_project_id`, the tagged ID of the Claude project the meeting's notes are written to, such as "claude_proj_01HX...". Ben finds the records for the meeting's run, which share a `meeting_assistant_id`, and reads the project ID from them.

The field can be missing. On a started record it is absent when the start failed before the assistant was tied to a project; on stopped and updated records it is absent when the assistant was not tied to one. Code that reads the field must allow for that.